# Feature spec: a "think harder" button for a chat app on Claude Sonnet 5.5

**Goal.** Users in a long conversation can ask for more effort on a difficult question. The app calls the Claude Messages API with prompt caching on.

**Rejected approach: change top-level `effort`.** Request settings affect the prompt cache just as prompt text does. Changing `effort` invalidates it, and so does changing the thinking configuration, the `speed` setting, the system prompt or a tool definition. A different structured outputs format also invalidates the cache for that conversation. The button should trigger none of these.

**Why the penalty matters.** Invalidated content is rewritten at 1.25x the input price for the 5-minute cache. Claude Sonnet 5.5 reads its cache at 0.05x input, so at list prices the rewrite costs 25 times a read, the same ratio as Claude Opus 5.5. If the app later moves, the ratio moves too: 12.5 times on Claude Haiku 5.5 (0.1x reads), and 50 times on Claude Fable 5.1, Claude Fable 5.2, Claude Mythos 5.1 and Claude Mythos 5.2 (0.025x reads).

**Chosen approach: per-message effort.** Setting effort in a message leaves the cached prefix usable.

**Evidence.** Anthropic compared both forms on the Messages API with Claude Fable 5.1, Claude Opus 5.5 and Claude Sonnet 5.5. The test conversation was cached, ran to about 100,000 tokens, and held the model's first reply with its thinking. The top-level change cost 20 to 40 times the in-message one, reaching up to $1.02 USD against up to $0.026 USD.

**Risk.** Per-message effort is in beta. Check model support again before pointing the app at any other Claude model.